**Q: Where does the beta header go in the Anthropic Python SDK when I want a very long batch response, and which imports do I need?**

Pass it in the `betas` list of `client.beta.messages.batches.create`, and import both request types from `anthropic.types.beta`. This asks Claude Opus 5.5 for extended output, the Message Batches API beta that allows `max_tokens` up to 300,000:

```python
import anthropic
from anthropic.types.beta.message_create_params import MessageCreateParamsNonStreaming
from anthropic.types.beta.messages.batch_create_params import Request

client = anthropic.Anthropic()

message_batch = client.beta.messages.batches.create(
    betas=["output-300k-2026-03-24"],
    requests=[
        Request(
            custom_id="long-form-request",
            params=MessageCreateParamsNonStreaming(
                model="claude-opus-5-5",
                max_tokens=300_000,
                messages=[
                    {
                        "role": "user",
                        "content": "Write a complete operations manual for a message queue service.",
                    }
                ],
            ),
        ),
    ],
)

print(message_batch)
```

Extended output works only in batches, on models with a batches ceiling in the output limits table. Swapping in Claude Opus 5.6 or Claude Sonnet 5.6 makes any request above 128,000 output tokens fail.